**Does a BAA with my cloud provider make it OK to send health data through EFS on Agent Platform?**

It does not. Enterprise Frontier Safeguards (EFS), in beta on Google Cloud's Agent Platform, must not be used for any traffic that includes protected health information (PHI). A Business Associate Agreement (BAA) with your cloud provider doesn't create an exception, so the rule is the same whether or not you have signed one. If some of your requests to Claude contain PHI, keep those requests out of EFS. A BAA signed with Anthropic is a separate matter: in that case EFS is not currently available to your organization on this platform.